**Getting headers and the request id in Rust SDK 0.3.0**

To obtain headers or the request id in the Anthropic SDK for Rust from version 0.3.0 (2026-12-18) onward, call `with_response()` or `raw()`. Names such as `header()` and `request_id()` still exist, but they now belong to getters that used to end in an underscore, a group that also covers `field()`, `fallback_from()` and `drag_from()`. The type that dropped its own `field()`, `header()`, `request_id()` and `request_workspace_id()` in that release is `Unvalidated`.